**Q: Why does privacy-legal care whether I'm a lawyer? What does that answer change?**

The role you give in the cold-start interview, the setup step of the privacy-legal plugin in Anthropic's claude-for-legal repository, feeds every skill's work-product header and output framing. A lawyer's outputs carry the header "ATTORNEY WORK PRODUCT." A non-lawyer gets research framing instead, together with attorney-review checkpoints before legally consequential steps. Because the answer is written into the plugin's configuration file, which its other skills read, one response during setup governs the header and framing across the whole plugin rather than only in the interview itself.